Sana, on a Pro plan, wants Claude Code cloud sessions to call a geocoding service that expects its key in an `X-Api-Key` header. She is adding a network secret, a key that Anthropic's agent proxy attaches to requests, to her Anthropic-hosted cloud environment.

For any API key that travels in a request header, she keeps the default **Secret type**, **Bearer**. Under **Allowed websites** she enters the API's hosts, such as `api.example.com`, where a leading `*.` would match every subdomain. The **Custom headers** row arrives with `Authorization` as the **Header name** and `Bearer` as the **Prefix**, and the key itself goes in **Value**.

Those defaults suit a standard bearer key. Since her service takes the bare value, Sana changes the header name to `X-Api-Key` and clears the prefix before pasting the key.